**Q: Claude Code's write-up after an unattended run was really thorough: clear, well organized, everything accounted for. Isn't that good evidence that the code is fine?**

It isn't. A clean write-up is not proof of clean code. A known trap with unsupervised Claude Code runs is exactly this: a tidy summary that reads fine while the actual diff touched a file you did not expect it to touch. The summary won't reveal that change. The diff, which is the record of what really changed in your files, will.

Treat the diff as your starting point. Run `/code-review` to walk the changes and flag issues, then read `git diff` yourself. Go through the files that were part of the plan, and then look for anything that changed outside it.